Deadline management in the dsar-response skill of Anthropic's claude-for-legal privacy-legal plugin directs Claude to research the currently operative response deadline for the specific right invoked and the applicable jurisdictions. Claude is to check whether an extension mechanism exists, how much time it adds, what notice the data subject must receive, and when the clock starts (the default is receipt, verified per regime), citing the controlling statute or regulation with pinpoint references. Effective dates are noted because data protection response timelines are amended frequently and new state laws introduce their own clocks.